**The onboarding credential and where its use ends**

The credential for onboarding calls on Claude Platform is not the one to use when you register and activate a customer's Enterprise Frontier Safeguards (EFS) bucket through the Admin API. Those calls are taken from the Admin API steps for customer-owned storage. Choose a credential as those steps describe: under "Authenticate your requests" for Amazon S3, or under "Authenticate your Cloud Storage requests" for Google Cloud Storage.